A live-captioning prototype built for a community theatre's Zoom rehearsals works well for about a minute and then goes silent, every single time. Its author wonders what is counting down.

A Zoom RTMS connection that closes after about 60 seconds is not answering the heartbeat, says the troubleshooting guide in the partner-built Zoom Plugin for Claude (anthropics/knowledge-work-plugins on GitHub). The heartbeat is a message with `msg_type` 12, and the client must reply to each one with `msg_type: 13` carrying the same `timestamp`:

```javascript
ws.on('message', (data) => {
  const msg = JSON.parse(data);

  if (msg.msg_type === 12) {
    ws.send(JSON.stringify({
      msg_type: 13,
      timestamp: msg.timestamp
    }));
  }
});
```

The guide gives two timeouts: about 60 seconds for the signaling connection and about 65 seconds for the media connection.